The `programs` object on a Claude API user profile holds the end customer's status in each Anthropic program that the API reports, the Cyber Verification Program being one. In a sample response for a new profile it reads:

```json
{
  "programs": {
    "cyber": null
  }
}
```

Anthropic populates it, so you don't send it when creating the profile. It plays no part in attribution, which is the linking of requests to an end customer.